InvokeModel is the only route to Resumable Messages on Amazon Bedrock (bedrock-runtime). Resumable Messages are a beta feature that lets a Claude response pause, return a resumption token, and finish in a later request. Converse does not provide the feature on this platform. The restriction holds for every model listed there, such as Claude Fable 5.2, Claude Opus 5.5, and Claude Haiku 5.5, and AWS GovCloud is excluded as well.